**`ClaudeSDKClient`**

`ClaudeSDKClient` is the class in the Python Agent SDK that maintains one conversation session across multiple exchanges. It is the Python equivalent of how the TypeScript SDK's `query()` function works internally: a client object that can continue conversations. The constructor accepts optional `options` and `transport` arguments, and every other method, such as `connect()`, `query()` and `disconnect()`, is async.

```python
class ClaudeSDKClient:
    def __init__(self, options: ClaudeAgentOptions | None = None, transport: Transport | None = None)
```